Support tickets at a motorcycle gear shop are mostly about deliveries and returns, yet its shopping assistant only helps riders find helmets and jackets. The developer's last extension took three separate chores: writing instructions, hooking up tools, and remembering (too late) to add tests.

For extending an existing agent, the Claude Code plugin from Claude for commerce, Anthropic's open-source blueprint for shopping and merchant agents, offers this command:

```
/add-commerce-flow
```

Each run adds one flow to the agent. The command copies in the flow's skill, wires the tools that the skill calls, and writes the flow's first eval cases, which are test cases for the agent's behavior. In the blueprint's shopping agent, skills load on demand, and customer care is one of the five. If the shop later wants a further capability, the developer runs the command again for that flow.